For a strict tool, enabling fine-grained tool streaming (unbuffered tool input on the Claude API) is no promise of small incremental fragments. The input may be delivered in larger parts, or all at once at the end of the call. The call's block may also remain open with its input cut short. Two rules follow: run the tool only when the stop reason is `tool_use`, and do not send an open block back in the next request.